Anthropic's Prompt Engineering Interactive Tutorial is the second course in the suggested order of the anthropics/courses repository on GitHub. It comes after Anthropic API fundamentals and before Real world prompting. The course introduction states that it is intended to provide "a comprehensive step-by-step understanding of how to engineer optimal prompts within Claude." It is structured to give learners many chances to practice writing and troubleshooting prompts themselves.